**Image padding in the Claude API**

Padding extends every image sent to Claude up to a multiple of 28 pixels, adding space on the bottom and right. It applies to Claude 4.7 and later models and to all other Claude models. The coordinate origin at the top left does not move. When converting returned coordinates to an original image, never divide by the padded size: use the resized size from before padding. Developers should also leave the image unpadded, since Claude performs this step itself.